# Keeping conversations alive during a fix or after a summary

Conversations already in progress may contain a change that invalidated their thinking blocks, and they need to keep working while you repair the code. You may also intend to lose thinking, for instance after writing your own summary. On the Claude API, with preserved-thinking models such as `claude-sonnet-5-6`, one beta setting serves both needs, and it can be retired when the history holds no more invalid blocks. Masking a change that the code goes on repeating is a misuse of it. Under the header `anthropic-beta: thinking-binding-controls-2026-08-01`, the setting is `thinking.block_binding.prefix_mismatch_behavior` with the value `"drop_block"`.